**Claude called `wait` but nothing's running on my side. Error? Empty string?**

Plain text works. With async tools on the Claude Messages API, your application answers `wait`, the tool Claude calls until a slow result arrives. Anthropic's Python loop replies with a `tool_result` that has no `status`, and chooses among three texts:

```python
if late_results:
    wait_answer = "A result arrived."
elif running:
    wait_answer = f"No news. The wait ended after {held_seconds} seconds."
else:
    wait_answer = "No call is running."
result = {"type": "tool_result", "tool_use_id": call.id, "content": wait_answer}
```

Your case is the third. `late_results` holds the final results just collected, `running` holds unfinished calls, and `held_seconds` is measured with `time.monotonic()`. When late results exist, they go in the same `user` message, after the results for the response's own calls.